**Does destroy mean the same thing for all three Claude Tag resources in Terraform?**

No, each type has its own result. These resources use the Claude Tag API, a beta available to Claude Enterprise organizations only.

- **`anthropic_beta_claude_tag_slack_channel`:** The channel is removed from Claude Tag together with its sessions and memory. You can't undo this.
- **`anthropic_beta_claude_tag_slack_workspace`:** Terraform stops managing the Slack workspace, and the workspace keeps its settings.
- **`anthropic_beta_claude_tag_bundle_target`:** The Bundle is detached from the channel or workspace that this resource attached it to.

The channel resource deserves the closest look in a plan, because destroying it loses data permanently. Its `deletion_protection` argument, on by default, makes such a plan fail while it's `true`.